Turning on the desktop extension allowlist in a Team or Enterprise organization makes Claude Desktop switch off two groups of installed desktop extensions, which are local MCP servers that members add to the app. The first group came from the directory but isn't on the organization's list. The second is every extension installed from an `.mcpb` file. An affected member gets an **Extensions Disabled** dialog, and the extension is marked **Disabled** and **Not allowed in your current organization.**